**Zoom error code 3001: shared access permissions**

Code `3001` has a shared-access form among the Zoom REST API's `403 Forbidden` scenarios, recognisable by its message:

```json
{
  "code": 3001,
  "message": "Authenticated user has not permitted access to the targeted resource."
}
```

According to the Zoom plugin's common-errors reference in Anthropic's knowledge-work-plugins repository, the cause is that the user hasn't authorized shared access permissions for the app. The solution is to direct the user to Zoom's support article "Allowing Apps Access to Shared Access Permissions".